# Worked Example: A Mailchimp User Reads the Marketing Plugin's Connector List

**Situation.** A marketing team uses Mailchimp and has installed the marketing plugin from Anthropic's repository anthropics/knowledge-work-plugins:

```bash
claude plugin marketplace add anthropics/knowledge-work-plugins
claude plugin install marketing@knowledge-work-plugins
```

The team wants to know which of the plugin's tool references Mailchimp could satisfy.

**Step 1: Read the notation.** In the plugin's files, `~~category` is a placeholder for the tool a user connects in that category. The plugin's own illustration is `~~marketing automation`, which could resolve to HubSpot, to Marketo, or to any other marketing platform with an MCP server.

**Step 2: Check marketing automation.** The included server for `~~marketing automation` is HubSpot. The other options named are Marketo, Pardot and Mailchimp, so Mailchimp appears here.

**Step 3: Check email marketing.** Klaviyo is the server included for `~~email marketing`. Mailchimp is again an alternative, listed with Brevo and Customer.io.

**Step 4: Check marketing analytics.** For `~~marketing analytics`, the plugin includes Supermetrics. Its other options are Google Analytics, Mailchimp and Semrush.

**Result.** Mailchimp is named in three of the plugin's categories: Marketing automation, Email marketing and Marketing analytics. In all three it is an "other option" and not an included server, since those places belong to HubSpot, Klaviyo and Supermetrics respectively. If the team connects Mailchimp's MCP server as its email marketing tool, a plugin file that says `~~email marketing` refers to Mailchimp for that team.